**Looking for a way to see every running job**

Sam develops a shared 3D-print-slicing server on the Model Context Protocol (MCP), used by many makerspace members. While moving to protocol version `2026-06-30`, he searches for the call that used to enumerate jobs and cannot find it.

The Tasks extension, `io.modelcontextprotocol/tasks`, has no `tasks/list` method. Its three methods are `tasks/get`, `tasks/update` and `tasks/cancel`. SEP-2663 (created 2026-04-27, Final) counts the absence as a security benefit under cross-caller correlation: with no list, a server cannot inadvertently leak the existence of one caller's tasks to another. It describes this as an improvement over the `2025-11-25` tasks specification, where a poorly scoped list could expose unrelated task IDs.

Sam drops his listing handler from the extension flow. Clients check a job by calling `tasks/get` with the `taskId` returned when the task was created.